# Code review: securing an MCP endpoint with the C# SDK

The pull request protects an MCP server that uses the MCP C# SDK (`ModelContextProtocol.AspNetCore` 2.4.0) and ASP.NET Core JWT bearer authentication. It sets `ValidIssuer`, defines no `JwtBearerEvents`, and maps the endpoint like this:

```csharp
app.MapMcp(mcpPath).RequireAuthorization();
```

**Scope isn't enforced.** Without a policy name, every valid token passes. Register an `mcp:tools` policy with `AddAuthorizationBuilder().AddPolicy(...)` that calls `RequireAuthenticatedUser()` and asserts that the space-separated `scope` claims contain `mcp:tools`. Then use `RequireAuthorization("mcp:tools")`, placed after `app.UseAuthentication()` and `app.UseAuthorization()`.

**The issuer check is loose.** `ValidIssuer` by itself also admits whichever issuer the metadata names. Replace it:

```csharp
IssuerValidatorUsingConfiguration = (tokenIssuer, _, _, configuration) =>
    tokenIssuer == issuer && configuration?.Issuer == issuer
        ? tokenIssuer
        : throw new SecurityTokenInvalidIssuerException("Unexpected issuer"),
```

**Challenges are incomplete.** A challenge is the `WWW-Authenticate` header that tells the client how to get access. The SDK's `401` challenge omits `scope`, and its `resource_metadata` URL may be wrong behind a proxy, so write it in `OnChallenge`: call `context.HandleResponse()`, send `Bearer scope="mcp:tools", resource_metadata="<PRM URL>"` (PRM is the Protected Resource Metadata document), and add `error="invalid_token"` if authentication failed. The SDK sends no `403` challenge at all, so add an `OnForbidden` handler that sends `Bearer error="insufficient_scope", scope="mcp:tools", resource_metadata="<PRM URL>"`.

**`Origin` is never validated.** The MCP transport specification requires it, and the SDK leaves it to you. This middleware guards against DNS rebinding:

```csharp
app.Use(async (context, next) =>
{
    var origin = context.Request.Headers.Origin.ToString();
    if (origin.Length > 0 && context.Request.Path.StartsWithSegments(mcpPath)
        && !allowedOrigins.Contains(origin))
    {
        context.Response.StatusCode = StatusCodes.Status403Forbidden;
        return;
    }
    await next();
});
```

Also set `builder.Configuration["AllowedHosts"]` to `localhost;127.0.0.1;[::1]` for this local server.